**Where retained covered-model data stays on AWS and GCP**

Prompts and outputs retained for Anthropic's covered models (Mythos-class and other designated models, kept for 30 days) remain with the cloud provider on two access routes. The data is kept in GCP when Claude is accessed through Google Cloud's Agent Platform, and in AWS when it is accessed through Amazon Bedrock. On either platform, an organization that runs with zero data retention cannot reach these models until it enables retention.